**Q: I came across something called Atomic Agents in the Claude marketplace. What is it, a model or an add-on of some kind?**

It's an add-on. Atomic Agents is a plugin listed in the Claude marketplace, at claude.com/marketplace/plugins/atomic-agents. Its listing describes it as a "comprehensive development workflow for building AI agents with the Atomic Agents framework." The name does double duty, then: Atomic Agents is the framework that you build agents with, and the plugin of the same name supplies a development workflow for that work. The listing's short summary puts it this way: "Build AI agents with the Atomic Agents framework. Includes specialized tools and best practice validation."